**`claude install` and `claude update` with server-managed settings in Claude Code v2.1.246 and later**

`claude install` and `claude update` in Claude Code v2.1.246 and later skip the security approval dialog for changes to an organization's server-managed settings. Each command runs with the settings you last approved, and the dialog appears in your next interactive session. One exception exists. If the organization's startup configuration waits for the settings fetch, for example by setting `forceRemoteSettingsRefresh`, the dialog still appears during these commands, and an install run from a pipe still fails with `Raw mode is not supported`.